A zoo's visitor kiosks repeat fixed instructions with every question: about 800 tokens for the aquarium and about 400 for the petting barn. On Claude Opus 4.8 the developer set up reuse of that repeated text, but neither prompt ever produced a cache entry.

Prompt caching has a minimum cacheable prompt length, and on Claude Opus 4.8 it is 1,024 tokens, above both prompts. Claude Fable 5.2 lowers the minimum to 512 tokens. After migration, the aquarium prompt can create cache entries with no code changes required, while the barn prompt is still too short at 400 tokens.

Reviewing prompts near the minimum is part of the move from Claude Opus 4.8 to Claude Fable 5.2, since any prompt of 512 tokens or more can create cache entries.